The CoSens plugin for Claude includes four skills, named document, recall, remember and workflow. As the marketplace listing describes them, document uploads authorized long files so they become searchable memory, recall retrieves durable context, remember saves short confirmed-durable items, and workflow uses the CoSens RSI tools to reuse Recipes and learn reusable methods.